A client may ask a Model Context Protocol (MCP) server for a protocol version that the server has never heard of, or for one that it recognizes but declined to support. Under revision 2026-07-28 of the Streamable HTTP transport, both cases get the same mandatory answer. The HTTP status is `400 Bad Request`, and the accompanying error tells the client which versions are available on that server. Its name is `UnsupportedProtocolVersionError`.